# Worked example: does Claude Science fit this researcher's needs?

Maya is a researcher on the Claude Max plan. She lists what she wants from an AI tool for her next project and compares each item with Claude Science, which is currently in beta.

**Need 1: "I want analysis code that is executed as well as drafted."**
Claude Science fits. Its tools cover both writing analysis code and running it.

**Need 2: "I want help looking things up in scientific databases."**
Searching scientific databases is one of the capabilities that Claude Science adds to Claude.

**Need 3: "Some of my analysis should run on computing resources other than my laptop."**
Claude Science includes tools for connecting to remote compute, which matches this request.

**Need 4: "When I reopen a result later, I want to see how it came about."**
Every result that Claude Science saves comes with a record of how it was made, so the saved output and its origin stay together.

**Need 5: "I tried the standalone Claude Science desktop app before and don't want to abandon that work."**
Earlier users of the standalone app are able to bring their work into Claude Science in Claude. Maya should read the Claude Science migration FAQs, which cover that move.

**Can she get it?** Max is among the plans in the rollout, along with Pro, Ultra, Team, and Enterprise. Had Maya been on Team or Enterprise, an Owner or Primary Owner would have needed to turn the feature on first.